**`advisor-tool-2026-03-01`: beta header and platforms**

`advisor-tool-2026-03-01` is the beta header for the advisor tool, the feature that lets a faster executor model consult a higher-intelligence advisor model mid-generation. Requests that use the tool must include this header. In the Python SDK it goes in the `betas` argument of `client.beta.messages.create`:

```python
betas=["advisor-tool-2026-03-01"]
```

The advisor tool has beta status on three platforms: the Claude API, Claude Platform on AWS, and Claude Models on Google Cloud (Anthropic managed).